A robotics lab runs agent sessions in a self-hosted environment and wants a monitoring role that can watch experiments but never disturb one. The engineer asks which denials make sessions untouchable for that role.

On Claude Platform on AWS, blocking every write route under `/v1/sessions` takes four denied IAM actions:

```text
aws-external-anthropic:CreateSession
aws-external-anthropic:UpdateSession
aws-external-anthropic:ArchiveSession
aws-external-anthropic:DeleteSession
```

One path stays open after that. `ProcessEnvironmentWork` is the action that lets a self-hosted sandbox worker poll for, acknowledge, heartbeat, stop and post results on environment work items. A principal holding it can still stop a session that runs in a self-hosted environment, regardless of the four denials.

The lab should therefore keep `ProcessEnvironmentWork` off the monitoring role and grant it only to principals that run self-hosted environment workers. The managed policy `AnthropicSelfHostedEnvironmentAccess` includes the action.